**Found "This folder is not trusted, so…" in our runner's log. Which flag is that about?**

The flag is `--trust-workspace`. When a Claude Code self-hosted runner's log contains a line with `This folder is not trusted, so`, two topics apply: the `--trust-workspace` flag and MCP (Model Context Protocol) servers. Check the Claude Code documentation for both.

Pay attention to where the message appears, because Claude Code has similar-sounding messages elsewhere. `Workspace not trusted.` when starting or restarting a background session belongs to background session errors, and `Added folder not trusted: <path>` belongs to workspace trust. The wording you found, in a self-hosted runner's log, is the one tied to `--trust-workspace` and MCP servers.